A marketing coordinator started a Claude Tag session in Slack as a trial run, and she asks her company's platform engineer to get rid of that one conversation while leaving everything else alone. The company is an Enterprise organization, so the engineer has a direct way to do this.

Anthropic announced on December 4, 2026 that a single Claude Tag session started in Slack can be deleted through a Compliance API endpoint, which is in beta. The engineer sends a DELETE request with the session's ID to that endpoint. The request targets only the session it identifies, which suits this job better than the organization's retention setting, since that setting acts on sessions that stay inactive past a chosen period. He checks the ID before sending, because a deleted session can't be restored.